Marcus teaches introductory statistics and runs a homework helper in which Claude executes Python. He wants students to see what the program printed, any complaints it raised and which files it produced. So far he has been asking Claude to repeat all of that in prose and then scraping the reply.

Scraping is unnecessary with the Claude Messages API and its code execution tool. Inside a `code_execution_tool_result` block, the `code_execution_result` shape provides `stdout` and `stderr` as strings, a numeric `return_code`, and a `content` array of `code_execution_output` blocks, each with a `file_id`. The `content` can instead be an error or an encrypted result, so Marcus checks `type` first. In Python, on the parsed block:

```python
result = block["content"]
if result["type"] == "code_execution_result":
    print(result["stdout"])
    print(result["stderr"])
    print("exit code", result["return_code"])
    file_ids = [out["file_id"] for out in result["content"]]
```